**Same edited conversation, different results**

Delete an early message from a conversation that holds thinking blocks, and the blocks after it fail the Claude API's prefix check, the test that the content before them is unchanged. Outside the Message Batches API, Claude Sonnet 5.6 answers with a 400 error. Claude Opus 5.5 might do the same, or might accept the failing blocks and bill for them. The outcome varies by model whenever the request makes no choice of its own, which means the beta setting `thinking.block_binding.prefix_mismatch_behavior` (header `thinking-binding-controls-2026-08-01`) is unset or `null`.